**Q: Which GitLab role should Claude Tag's account get? I was going to give it a high one so nothing breaks.**

Go the other way and grant the lowest role that covers the work you want done. The role you give Claude's GitLab account in a group or project determines which GitLab API calls succeed. Reading code and browsing issues and merge requests needs less than creating issues, posting review comments, or acting on pipelines. Decide first whether Claude will only look at things or also write, then pick the role that matches. GitLab's permissions reference at https://docs.gitlab.com/user/permissions/ lists what each role allows.